Millennium has 340+ investment teams, according to an article Anthropic published on August 6, 2026, and many of them are among the places where staff use the same Anthropic tool. Employees of the investment firm rely on it when they write software, when they build products and when they improve their workflows. That tool is Claude Code.